No policy logic is needed for the initial end-to-end check. A service that consumes the request and always replies `{"action": "allow"}` is enough, provided it is publicly reachable over `https://`. A TLS-terminating reverse proxy on your own host is one way to get there; a reverse-tunnel service is not. After an administrator enters the URL as the Inference hooks endpoint, **Test connection** displays the allow verdict. Because unsigned traffic passes too, hold off on enforcement until this AI security server verifies signatures. Inference hooks require a Claude Enterprise organization.